**Tidying history and repeated nudging: two mistakes with Claude Sonnet 5.5**

Cleaning already-sent status nudges out of the conversation looks harmless, but the prompt cache and preserved thinking stay intact when those messages remain in place on subsequent requests, so keep them. Nudging again and again is the second mistake. Claude Sonnet 5.5 may read harness text that shows up often after tool results as possible prompt injection, so a turn that is still quiet after two or three nudges should get no more. These two constraints are the rules for progress reminders sent by a harness.